**Sample Kickoff Email at a Government Agency**

Subject: Input needed for our Anthropic application

Colleagues,

The vendor of our Claude-based coding assistant has asked us to apply to Anthropic for Enterprise Frontier Safeguards (EFS), a beta program. Its link opens Anthropic's Verification Portal, where program applications are filed. Review can take several weeks, so please reply soon.

**Legal:** As a public body, we must provide a government web page that names our agency. In return we may leave out the registration details, the majority owner and the finance figure. Please confirm how we are classified, because a separate legal entity, or a government-owned or controlled lab, enterprise or fund, still has to give registration details. Universities have their own rules: a private one adds an accreditation ID and may omit the registration number, while a public one adds the accreditation ID and the web page and may omit the finance figure, majority owner and registration number.

**Cloud administrators:** Send the IDs of any other Claude organizations, AWS accounts, Azure subscriptions and Google Cloud projects of ours that use Claude. For Google Cloud, the form wants project numbers.

**Product owners:** Does anyone outside the agency use a product that we built on Claude? Can those people prompt the model? Include a link to the product and a brief description.

**Security:** Nominate a contact who is reachable 24/7 and whose address is on our email domain.

One caution for whoever completes the form: if the portal requests a business check from our agency, don't begin it yet. Ask our Anthropic account team or contact Anthropic support first.

Thank you.